**Q: I assumed deleting a user profile in the Claude API gives back an empty response. Does it return anything? And where is it in the reference?**

It does return something. The Delete User Profile endpoint, `DELETE /v1/user_profiles/{user_profile_id}`, returns a `BetaDeletedUserProfile` object. In Anthropic's example of a 200 response, the JSON carries `id`, `type` and `user_profile_id`, with `type` set to `user_profile_deleted`.

As for where to find it, the endpoint sits in the beta section of the Claude API reference, under user profiles, and the `Beta` prefix appears in the name of the returned object too. Write your client to expect a JSON body from this call.